Repairing a broken Amazon S3 bucket in the Enterprise Frontier Safeguards (EFS) beta isn't the moment to switch setup files when the IAM roles carry fixed names. Put the existing arrangement back and consult the file you originally deployed for that customer-owned bucket as you do so. A role called `anthropic-efs-ingest` is one example of the fixed naming that this rule covers.